Your container starts for a self-hosted Claude Managed Agents session, and its worker fails with a message asking for the environment key. Look at the installed version and at the per-session secret. A worker can run on the secret alone only from Python SDK 1.5.0, TypeScript SDK 0.125.0, Go SDK 1.72.0 or `ant` CLI 1.32.0 onward, and it needs that secret passed in as `ANTHROPIC_WORK_SECRET`. What you should not do is add `ANTHROPIC_ENVIRONMENT_KEY` to silence the error, since that hands a single-session container access to every session in the environment.